**How the Scheduled tasks switch affects Claude in Slack**

With the **Scheduled tasks** switch off for a Claude organization, Claude Tag does no work for anybody in Slack, whether they mention Claude in a channel or send it a DM. A restriction on the organization that blocks Claude Tag has the same result. The notice people receive refers to scheduled tasks as Routines: "Claude Tag is unavailable because Routines aren't enabled for your organization. Admins can manage Routines at claude.ai → Admin settings → Capabilities → Remote sessions."